**Permission `type`, `role` and `expirationTime` in Google Drive**

A permission in the Google Drive API v3 pairs a `type` with a `role`. The google-drive-api skill in Anthropic's claude-tag-plugins repository gives the values:

```
type: user, group, domain, anyone
role: owner, organizer, fileOrganizer, writer, commenter, reader
```

`expirationTime`, a timestamp in RFC 3339 format, is settable only on `user` or `group` permissions whose role is something other than `owner`. Ownership transfer needs two things together: the param `transferOwnership=true` and `role=owner`.